**Textbook passage: what fallback can and cannot recover**

On Claude Platform, a safety classifier can decline a request. The result is a refusal, an HTTP 200 response whose `stop_reason` is `refusal`. Fallback sends the same request to another model, which has its own safeguards and can usually answer. Four limits shape how far an application can rely on it.

The first limit is the trigger. When a reply declines in ordinary text, fallback doesn't start. A request that carries a schema, through structured outputs or strict tool use, can also end in a refusal with no fallback attempt. A second try is therefore likely but never promised, and the application still needs a message for the user when none happens.

The second limit is continuity. Any thinking that the first model produced usually can't be read by the model that takes over. A design that expects the second model to pick up the first model's line of reasoning will usually be disappointed.

The third limit depends on the model. Three retry approaches exist: server-side fallback (beta), where the API retries inside one request; client-side fallback (beta), a setting on the SDK client; and retry code that you write. Claude Haiku 5.5 supports only the last two. Its refusals also carry no fallback credit, the credit that a hand-written retry otherwise redeems to avoid paying for a second cache write.

The fourth limit is money. A successful fallback doesn't imply that the refused attempt was free. A refusal that interrupts a response partway is billed, and certain categories are billed even when the refusal arrives before any output.